**Why a deferred Claude Code tool call may not end up pending**

Sometimes a hook postpones tool calls in a `claude -p` run, yet no call is left waiting: each one is refused, and Claude is told to issue it again. This is what Claude Code v2.1.349 and later does after retrying a response without streaming. On earlier versions, the same situation sent the postponed calls into the normal permission flow. The hook decision affected is `permissionDecision: "defer"`, returned from a `PreToolUse` hook, the event that fires before a tool call runs.